**Q: Cloning a `Client` in anthropic-sdk-rust isn't worth a review comment, correct? What about wildcard arms and JSON lookups?**

Correct. REVIEW.md, the review instructions for the Anthropic SDK for Rust, lists `clone` of a `Client` or of a resource handle among the patterns in hand-written code that reviewers should not report.

The other two patterns on that list answer the rest. A `_` arm that passes over kinds of block or event that the code has no use for is not reported. Neither is reading a `serde_json::Value` by key, which gives `null` and does not panic.